On Monday, Kofi notices a process from Friday's MCP testing still running on his Linux desktop. He had expected it to time out over the weekend.

The process is `mcpdod`, the daemon that the MCP Inspector's mcpdo tool (v2) uses to keep connections open between commands. It exits by itself about 60 seconds after its last connection closes, but it has no maximum lifetime. While any connection is open, it stays up, so a connection left open on Friday would explain it.

Because the daemon sets its process title to `mcpdod`, he can find a stray one by name and then stop it:

```bash
pgrep mcpdod
mcpdo daemon stop
```

Sending the process `SIGINT` or `SIGTERM` stops it as well. Closing every connection at the end of a session also works, since the daemon then exits about a minute later.